**Lawve AI: a library of legal skills in the Claude marketplace**

Lawve AI is a plugin listed in the Claude marketplace on claude.com. Its tagline is "Discover expert-written skills for legal work", and what it offers is a way to browse a curated library of legal AI skills. In this library, a skill is an entry that covers one specific legal workflow and carries instructions authored by a practitioner.

Authorship is a central part of how the plugin is presented. According to its marketplace listing, the skills are written by three kinds of contributors: practicing lawyers, in-house counsel and legal technologists.

The library is organized around tasks. Every skill covers a specific workflow, and the listing names five examples:

- contract review
- NDA analysis
- GDPR compliance
- legal drafting
- jurisdiction-specific research

The intended audience resembles the group of authors. Lawve AI addresses people who work at a law firm, people who work in-house, and people who are building legal tech, and it invites all three to bring expert guidance into their workflow. The listing's claim, then, is that skills written by lawyers, in-house counsel and legal technologists are available to users working in law firms, in-house roles and legal tech development.